**First time with the Anthropic Python SDK on AWS. Do I have to pass my keys and a URL into the constructor to use Claude Managed Agents on Amazon Bedrock?**

You can create the client with no arguments at all:

```python
from anthropic import AnthropicBedrock

client = AnthropicBedrock()
```

`AnthropicBedrock` locates your credentials through the default AWS credential chain. For Claude Managed Agents, which is in beta on Amazon Bedrock, it sends requests to `https://bedrock.{region}.amazonaws.com/anthropic`.

Prepare the environment before creating the client. Use an IAM role's credentials, set `AWS_REGION` to a region where Claude Managed Agents is available, and unset `AWS_BEARER_TOKEN_BEDROCK` so that the client signs requests with your AWS credentials.